**`messages.create` with an image in the Python SDK**

`anthropic.Anthropic().messages.create` makes a vision request when a user message holds both an image block and a text block. This Python call to the Claude Messages API uses `claude-opus-5-6` with `max_tokens=1024`. Following Anthropic's example, the image comes first in `content` and the question comes second.

```python
import anthropic

image_block = {
    "type": "image",
    "source": {
        "type": "url",
        "url": "https://platform.claude.com/docs/images/vision-example.jpg",
    },
}

message = anthropic.Anthropic().messages.create(
    model="claude-opus-5-6",
    max_tokens=1024,
    messages=[
        {
            "role": "user",
            "content": [
                image_block,
                {"type": "text", "text": "What is in the above image?"},
            ],
        }
    ],
)
print(message)
```